**Running a Claude Code session on your own network and files**

Some work needs the files and network of your own computer. A Claude Code cloud session isn't the fit for that, since each cloud session runs in a cloud environment with its own configured network access. To keep the session on your machine while still reaching it from the web and mobile interfaces, use Remote Control. No cloud environment is involved in a Remote Control session.